The data processor role belongs to a different company on each way of using Claude through AWS. With Amazon Bedrock, AWS fills it, Anthropic does not retain inference inputs or outputs, and Anthropic's Zero Data Retention (ZDR) program does not apply. With Claude Platform on AWS, Anthropic processes inference data as an independent data processor. Covered Models, the models that carry their own data retention requirement, are subject to that requirement on both platforms.